**From a node UID to a SPIRE entry**

Registering a Kubernetes pod against a single node's SPIRE agent starts with that node's UID:

```bash
kubectl get node <node-name> -o jsonpath='{.metadata.uid}'
```

The UID completes the node's auto-generated agent ID, which serves as the parent. Namespace and service account usually identify the pod. Substitute the UID for `NODE_UID`:

```bash
spire-server entry create \
  -spiffeID spiffe://prod.example.com/ns/inference/sa/worker \
  -parentID spiffe://prod.example.com/spire/agent/k8s_psat/prod-cluster/NODE_UID \
  -selector k8s:ns:inference \
  -selector k8s:sa:worker
```

That parent covers one node only, so an entry meant for the whole cluster should be parented to a node alias. The resulting registration entry gives the pod the SPIFFE ID it uses for Workload Identity Federation with the Claude API.